When a Claude response stops early and `stop_details` holds no `available` token, the application has no token to resume with, yet the turn is not necessarily lost. The next step is to read `stop_reason`. For `model_context_window_exceeded`, `max_tokens`, `server_timeout` and `pause_turn`, there is guidance on handling a response without a token. Continuing a tokenless turn and repairing a failing request are the two subjects of the troubleshooting page for Resumable Messages, the beta feature of the Claude Messages API that uses the header `resumption-2026-10-08`.